A session in Claude Managed Agents is a stateful resource, and its transcript persists until you delete it. The same holds for a session created with async tools, the beta feature that lets the agent keep working while tool calls run. Async tools are not eligible for zero data retention (ZDR), except for self-hosted Managed Agents under Legacy ZDR.